A backend engineer at a logistics firm has several hundred document pieces in a JSON file and needs a brief recap of each for a search index. She is unsure what the request to Claude should look like.

The Claude Cookbook guide on retrieval augmented generation (RAG), published July 2, 2024, shows it with the Anthropic Python SDK. Its function `generate_summaries(input_file, output_file)` loops over the chunks (document pieces) and makes one Claude API call for each:

```python
response = client.messages.create(
    model="claude-haiku-5-5",
    max_tokens=1024,
    messages=[{"role": "user", "content": prompt}],
)
summary = get_text(response).strip()
```

Here `client` is the Anthropic client, `prompt` holds the summarization instructions together with the chunk's heading and text, and `get_text` is a helper that the guide applies to the response to obtain its text. The whole prompt travels as a single user message.